Success Metrics, part of the brief produced by the campaign-plan skill in Anthropic's Marketing plugin, defines key performance indicators (KPIs) aligned to the campaign objective. It contains a primary KPI with a target number, 3-5 secondary KPIs, an explanation of how each metric will be tracked, and a recommended reporting cadence. If a product analytics tool is connected, the skill tells Claude to reference any available historical performance benchmarks to inform the targets.